**A teammate told me the Supabase plugin for Claude Code can branch databases, but that the feature is still experimental. Is she right?**

Yes, on both counts. Database branching appears among the key features of the official Supabase plugin for Claude Code, and its listing in the Claude plugin marketplace words it as "experimental database branching for development workflows." The stated purpose is therefore development work, and the experimental label comes from the listing itself. Branching is the only feature in that list to carry the label. The others, including SQL query execution, table design with migration tracking, log retrieval, TypeScript type generation and Edge Function deployment, are listed without it.